A Claude Code cloud session, which runs on a cloud VM, requires GitHub when it works on a GitHub repository. The exception is starting it from the terminal in a way that bundles your local repo:

```bash
claude --cloud
```

When `--cloud` bundles the local repository, the GitHub requirement doesn't apply. Local sessions don't require GitHub, and neither do local sessions with Remote Control, since both run code on your machine.